**Q: Writing a runbook for EFS bucket replacement on Google Cloud. Can someone give me the checklist?**

For a platform's bucket under Enterprise Frontier Safeguards (EFS, in beta) on Claude Models on Google Cloud (Google managed), there are four steps, in this order:

1. Respond to the current bucket's open Safety Cases (reports of possible misuse from automated review) and wait until they close.
2. Add a second module block and output to your Terraform `main.tf` under new names, then run the Terraform commands again.
3. Set up the new bucket's notifications.
4. Sign in as an admin and save the new bucket.

Put a warning at the end of the runbook: keep the old bucket working until it expires. Anthropic still needs it for the data already stored there.